**`/phone/locations` (Zoom Phone API)**

`/phone/locations` is the Zoom Phone API path under which emergency service locations are managed. The endpoint inventory in the partner-built Zoom plugin for Claude places it in the Emergency Service Locations tag. A GET on the bare path lists locations and a POST adds one, while appending a `locationId` allows a single location to be read, updated or deleted.

```
GET    /phone/locations               listLocations
POST   /phone/locations               addLocation
GET    /phone/locations/{locationId}  getLocation
PATCH  /phone/locations/{locationId}  updateLocation
DELETE /phone/locations/{locationId}  deleteLocation
```